**`ERR_BLOCKED_BY_CLIENT`**

`ERR_BLOCKED_BY_CLIENT` is a browser error that, according to the Team Chat troubleshooting guide in the partner-built Zoom plugin (anthropics/knowledge-work-plugins), means a browser extension, ad blocker or privacy filter blocked a request. The guide suggests testing in Incognito or with extensions disabled for the host. It also says to confirm the backend route with `curl` before treating the error as a server failure.